**`was not run`**

`was not run` appears in a `sessionStatusLine` entry of `main.log` when Claude Desktop on third-party (3P) didn't start the status line program, the installed program whose first printed line shows above the message box. The entry gives the cause, and that cause is what to fix. Examples are a folder that users can write to and a Windows path outside `Program Files`. Restart Claude Desktop after the fix, because it doesn't log every failure of the same kind.